# Questions About Where a Claude Cowork Teardown Goes

A competitive teardown in Claude Cowork scores competitor screens against heuristics and compares them with a team's own product. Connectors, the links a user adds between Claude and outside tools, and artifacts affect what Claude draws on and where the result can go.

**Where is the scored teardown saved?**
Claude writes it to the working folder, the folder on the user's machine that it was given access to in the Claude desktop app.

**How does the teardown reach a competitive workshop?**
With the Miro connector, Claude drops the scored teardown onto a board.

**Can the result be a shareable Doc?**
Yes, through Google Drive. That connector is optional for this audit. It lets Claude write the teardown back as a shareable Doc, and it also lets Claude read the competitor docs folder.

**What is Figma's role?**
Figma supports the comparison itself. Connected to it, Claude can view competitor screens side by side with the team's current frames.

**What suits product leadership?**
A published artifact does, because it gives them one link. A request such as this creates it:

```
Publish that teardown scorecard as an artifact. Keep a "what changed since last quarter" note at the top.
```

**How does that scorecard stay current?**
Static teardowns go out of date quickly because competitors ship weekly. The scorecard refreshes when the user re-runs their saved audit skill, such as a custom `/heuristic-audit`, or puts that skill on a schedule.